**I expected a CDN script import to work in my MCP App like on any web page, but my `App` import from unpkg seems blocked. What am I missing, and is unpkg fine for production?**

An MCP App, the interactive UI your MCP server renders in a Claude conversation, runs in a sandboxed frame. By default that frame only runs scripts that are inline or from its own origin, so the `unpkg.com` import is blocked. Allow the origin with a `csp` setting on the UI resource's content entry, in JavaScript:

```js
_meta: { ui: { csp: { resourceDomains: ['https://unpkg.com'] } } },
```

For production, serve the MCP Apps SDK client script from your own origin, or bundle it into the HTML, and list only that origin in `resourceDomains`.